The owner of a small industrial fasteners company hears the same complaints from his four reps: they plot their drives themselves, they spend evenings on paperwork, and promised callbacks get forgotten. He wants to know whether any vendor claims to address all three.

Badger Maps does, in its Badger Maps (Standard) listing in the Claude marketplace. It names three problems of what it calls "the old way of field sales": reps planning routes by hand, hours of admin after a long day in the field, and follow-ups that fall through the cracks. It then claims that "Badger AI eliminates all of it," Badger AI being the AI layer on the Badger Maps platform. This is the company's own claim. The features it describes alongside that claim include the AI Route Planner, automated CRM updates, Automated Follow-Up Emails and Automated Scheduling Emails.